**Service account and federation resources require an `org:admin` token**

Five resource types in the Anthropic Terraform provider need an `org:admin` token on the Claude API:

- `anthropic_service_account`
- `anthropic_workspace_service_account`
- `anthropic_federation_issuer`
- `anthropic_federation_rule`
- `anthropic_federation_rule_workspace`

The token can come from a federation profile whose rule has the `org:admin` scope, or from a login with `--scope org:admin`. An Admin API key doesn't work for these types, and neither does a workspace-scoped Developer API key.